**Q: When Claude pulls something up from an old chat, how do I tell which conversation it came from?**

Look at the citations. When Claude references previous conversations through past chat search, the feature that lets it search your earlier chats on request, it shows citations linking back to the original chats. Alongside them is an option to delete specific conversations. The search itself appears in your current chat as a tool call.

Past chat search is available on paid plans (Pro, Max, Ultra, Team and Enterprise) on the web, Claude Desktop and Claude Mobile apps. It isn't available if your Enterprise organization uses customer-managed encryption keys, because conversation content is encrypted.